Stripe's Scala-to-Java migration is the concrete result that Anthropic's customer case study of Stripe highlights. A team at the company used Claude models to convert 10,000 lines of Scala to Java in four days. Done by hand, the project had been estimated at ten engineering weeks. Completing it enabled a newer version of the JDK (Java Development Kit), along with performance improvements that had been stuck behind the manual effort required.